Having the model propose options before building is the recommended way to get meaningfully different design directions across runs on Claude Sonnet 5, because that model does not accept `temperature`. The approach breaks the default visual style and puts the choice in the user's hands. An example prompt:

```text
Before building, propose 4 distinct visual directions tailored to this brief (each as: bg hex / accent hex / typeface, plus a one-line rationale). Ask the user to pick one, then implement only that direction.
```